**So if I connect Polywhaler, Claude can look at Polymarket and Kalshi data but can't actually place a bet with my money?**

Right. None of the tools in the Polywhaler plugin for Claude can place orders, move money or access a trading account. The plugin is for researching large trades on those prediction markets.

Every tool is read only, apart from the watchlist, which is the set of wallets you follow. If you allow it when you connect, Claude can follow and unfollow wallets for you there. That is the only place where the plugin makes changes, and it affects which wallets you follow, not any order or funds.